Crossword setters at a neighborhood newspaper share a Ruby terminal tool that requests clue ideas from `claude-opus-5-6`. They want only the clues on screen, ready to copy into the grid editor.

The Anthropic Ruby SDK returns Claude's answer as content blocks under `message.content`. A block that holds text has the class `Anthropic::Models::TextBlock`, and `block.text` gives its wording. The tool iterates with `each` and prints a block only if it passes the class check:

```ruby
message.content.each do |block|
  puts block.text if block.is_a?(Anthropic::Models::TextBlock)
end
```

The `message` variable is what `client.messages.create(...)` returned. One detail is easy to mistype: the block class sits under the plural `Anthropic::Models`, while the model constant used in the request, `Anthropic::Model::CLAUDE_OPUS_5_6`, sits under the singular `Anthropic::Model`.